**Q: My Claude Code cloud sessions clone and push fine using my `gh` token. What else do I need for Auto-fix on pull requests?**

You need the Claude GitHub App installed on that repository. Auto-fix for pull requests in Claude Code cloud sessions depends on the app, and installing it on a repository also enables Auto-fix for the pull requests in that repository.

Connecting through `/web-setup`, which shares your local `gh` CLI token with your Claude account, lets sessions reach repositories whether or not the app is installed. That explains why cloning and pushing work for you, but the token doesn't meet the Auto-fix requirement. Teams that want Auto-fix are best served by the GitHub App connection method.